Company-branded pitch decks, board materials and client presentations are the uses named in the description of a generated PowerPoint template skill. To support them, its SKILL.md records the template's width, height and layout count, then supplies a Key Layouts table (index, name, use), per-layout Placeholder Mapping tables (idx, type, position, use) and a section on Content Area Boundaries. Exact placeholder positions are marked as critical in the mapping. The tool that writes such a file is ppt-template-creator, found in Anthropic's anthropics/financial-services GitHub repository.